May 23, 2027 comes roughly four months after January 22, 2027, the day Claude Opus 4.5 retires on the Claude API. The later date is the one AWS listed for retiring Claude Opus 4.5 on a different platform, as relayed in Anthropic's November 23, 2026 deprecation notice. That platform is Amazon Bedrock.